To keep her travel-booking agent aware of time, Mei writes a line like `elapsed 20s / 60s` into the conversation. For tidiness, she plans to strip out the old time lines before every new Claude API request so that only the current one remains.

That cleanup works against prompt caching, which avoids reprocessing a prefix that matches an earlier request. The right pattern is to append the elapsed time only to the end of the newest user message and leave each earlier clock exactly where it is. The cached prefix then still matches on the next request.

A clock is also just a count the model can see and pace itself to, and the model may not respect it. Mei should pair it with a timeout enforced by her own code, which ends the task when the signal alone doesn't.